**New to the Claude API. How do I switch on a beta feature, and can I use two at the same time?**

Each beta has a name, and you enable it by sending that name in the `anthropic-beta` HTTP header of your request. For the MCP connector, which connects the Messages API to remote Model Context Protocol servers, one such name is `mcp-client-2026-09-15`:

```
anthropic-beta: mcp-client-2026-09-15
```

Two or more betas fit in the same request. List their names in that header with commas between them:

```
anthropic-beta: mcp-client-2026-09-15,inline-tools-2026-09-15
```

In the Python SDK, calls to `client.beta.messages.create` take beta names as a list, such as `betas=["mcp-client-2026-09-15"]`. For the MCP connector specifically, include only one name that starts with `mcp-client`.